Finance at a fitness-studio franchise wants to know what Claude Enterprise costs, while the training lead wants to know whether staff actually use it. A developer has been copying figures into two spreadsheets by hand and expects that automating both will take two keys.

A single scope serves both audiences. An Enterprise Admin API key with `read:analytics` reads reports from two analytics APIs. The Usage and Cost Analytics API returns token usage and cost reports, which suit the finance sheet. The Claude Enterprise Analytics API returns engagement, adoption, cost and usage reports, which answer the training lead's question.

The developer should ask the primary owner to create the key, because `read:analytics` is not a Compliance API scope and an organization owner cannot select it. The audit scope `read:org_audit` is no substitute: it does not cover the analytics APIs.